**Briefing: Anthropic's webinar "The State of Cybersecurity: What Frontier AI Changes for Security Leaders"**

**Date and audience.** Anthropic scheduled this webinar for Nov 5, 2026, from 9:00 to 9:30 AM PT. The half-hour session was billed as a briefing for chief information security officers (CISOs) and other security leaders. It had two stated subjects: what attackers can now do with AI, and how a security program should be adjusted to keep up.

**Speakers.** Two featured speakers were listed, Riggs Goodman and Brett Andrews, both from Applied AI at Anthropic.

**Premise.** Anthropic's description of the event opened with a claim about the present state of attacks: "Attackers now use AI to find and exploit software vulnerabilities, and security teams are under pressure to find and fix them sooner." In Anthropic's account, the effect reaches the management of security work as well, because it changes how programs set their priorities and how they measure their teams.

**Evidence to be presented.** The speakers were to walk through what Anthropic's published threat research shows about the ways attackers use AI. The first item on the list of what attendees would learn was, accordingly, how attackers are using AI today, based on that research. The announcement paired this with a look at the defenders' response, namely what security leaders are changing in their programs as a result.